"SIMPLE START" is the name of the startup approach followed by the orchestrator of the clinical-trial-protocol-skill, in Anthropic's anthropics/healthcare repository. The orchestrator is the main skill file that runs the step-level subskills. It instructs Claude to display the welcome message first, then ask the user to confirm with a yes or no that they are ready to proceed, and wait for that answer. After confirmation, Claude is told to jump directly into the Full Workflow Logic and run the subskills sequentially.